**Allowing or blocking a whole GitHub organization's marketplaces in Claude Code**

An administrator who wants one rule to cover every plugin marketplace repository in a GitHub organization can write an owner wildcard, `"owner/*"`. Support for that entry arrived on August 6, 2026, in Claude Code 2.1.223. To allow the organization's repositories, the wildcard goes in the `strictKnownMarketplaces` managed setting. To block them, it goes in the `blockedMarketplaces` managed setting.